**How to create and update the webhook-demo agent with `ant apply`**

In the anthropics/claude-quickstarts repository, one demo agent serves every webhook-started self-hosted sandbox provider: vercel/, modal/, daytona/, cloudflare-worker/ and cloudflare-containers/. Its definition is agents/webhook-demo.md, inside managed-agents/self-hosted-sandboxes/webhook-demo/. These steps need the `ant` CLI 2.0 or later.

1. **Apply from the webhook-demo directory.** Run the command there, not from the parent directory.

```sh
ant apply .
```

It shows a plan and, once you approve, creates both the agent and the self-hosted environment that is declared in environments/webhook-demo.yaml.

2. **Check what was sent.** The frontmatter, meaning the settings at the top of the file, becomes the agent's configuration. The text under it becomes the system prompt. The agent's ID and version are recorded in claude-lock.json.

3. **Edit either part.** You can change the configuration, the system prompt or both. The two metadata keys are marked safe to remove, so deleting them is one possible edit:

```yaml
metadata:
  anthropic_quickstart: self-hosted-sandboxes/webhook-demo
  anthropic_cookbook: claude-quickstarts/self-hosted-sandboxes
```

The first key names the example within the quickstart. The second tells Anthropic which quickstart the agent came from.

4. **Apply again.** Running `ant apply .` after an edit publishes a new version of the same agent, because claude-lock.json remembers which resources the files became.

The claude-quickstarts repository ignores claude-lock.json, since every reader creates their own resources. In a project of your own, commit the file.